For a construction-estimating tool, the developer has a fixed cast in mind. The estimator agent may ask a materials-pricing agent or duplicates of itself, large background jobs must use version 2 of a blueprint-reading agent, and nobody else joins.

One `multiagent` block in Claude Managed Agents (beta) expresses all of it:

```json
{
  "multiagent": {
    "type": "multiagent_20261001",
    "subagents": {
      "type": "enabled",
      "inline_agents": { "type": "disabled" },
      "predefined_agents": ["agent_01J8XkN5uT3vHpLqRfWdY2", { "type": "self" }]
    },
    "workflows": {
      "type": "enabled",
      "inline_agents": { "type": "disabled" },
      "predefined_agents": [
        { "type": "agent", "id": "agent_01Lm4cV8yQ2tNs7XbKdR5h", "version": 2 }
      ]
    }
  }
}
```

Under `subagents`, which covers direct delegation, the bare string is the pricing agent and `self` allows copies. Under `workflows`, the programs that run many agents in the background, the entry pins version 2. Disabling `inline_agents` in both places rules out unsaved, improvised agents, and each list is non-empty, as that setting requires to avoid a 400 error. Amazon Bedrock doesn't take this type.